**The fraud-detection skill's three enrichment sources**

The fraud-detection skill in Anthropic's anthropics/healthcare repository draws on three enrichment sources. ICD-10-CM, taken from NLM Clinical Tables, supplies code validity and code descriptions. CMS Coverage (LCD/NCD) is a medical-necessity policy index that is cached and feeds the adjudication of D4, one of the skill's detectors whose findings require judgment. The NPI Registry provides each provider's taxonomy and status.